The beta header `fine-grained-tool-streaming-2025-05-14` has been replaced on the Claude API by a field on each tool. Fine-grained tool streaming, which sends tool input unbuffered and unvalidated, should be turned on with `eager_input_streaming` in the tool definition. The header also carries a restriction: it can't accompany a computer use or browser use toolset entry, and the API rejects any request containing both. The remedy is to drop the header and put the field on whichever user-defined tools need unbuffered input.